Twelve runners finish a relay, yet the club's results importer saves only one. Its prompt asks Claude Sonnet 5.5 for one JSON record on each line, without structured outputs, and the parser keeps just the last JSON value.

When the answer is several values in a row, keep the last run of values separated only by spaces, commas or line breaks. This Python function takes the content of the Claude API response's `text` blocks, once responses with `stop_reason` `"max_tokens"` have been rejected:

```python
import json

def last_run(text):
    decoder, run, i, end = json.JSONDecoder(), [], 0, 0
    while i < len(text):
        if text[i] in "{[":
            try:
                value, stop = decoder.raw_decode(text, i)
            except json.JSONDecodeError:
                i += 1
                continue
            if text[end:i].strip(" ,\r\n"):
                run = []
            run.append(value)
            i = end = stop
        else:
            i += 1
    return run
```

Check that the result has the expected fields, and retry once if it doesn't. In testing on Claude Sonnet 5.5, this parsing approach made nearly every response usable without changing its accuracy.